Measuring, changing one thing at a time, and keeping what holds up matters more than any particular agent architecture, in Anthropic's view. The reasoning is that best-practice guidance shifts as models change, which reduces the weight any single design should carry. Diane Sarkis made this argument in Anthropic's October 22, 2026 article about when to fold subagents (agents with their own context window, tools and instructions) into a main agent loop.